A Claude Agent SDK agent that loads existing auto memories but never records new ones in `~/.claude/projects/<project>/memory/` may lack the tools it needs. Auto memory has no dedicated memory tool for saving. The agent, whether built in Python or TypeScript, stores new entries through the same standard tools it uses on other files, which means the `Write` and `Edit` tools have to be enabled.